**Q: launch-your-agent: which model, and when is it chosen?**

The model pick happens at launch. Anthropic's launch-your-agent skill for Claude Code, which builds agents on Claude Managed Agents, takes the newest Opus-class model at that point, and from then on Claude shows the full model slug, meaning the model's complete identifier. The interview does capture your model and budget posture earlier: the default is the newest Opus-class model, putting quality first, and the skill drops to a Sonnet-class model only if you explicitly want cheaper or faster runs.